**Where should a two-minute custom tool run?**

*Hi all! My Claude Managed Agents client is written in Rust, and one custom tool, a report builder, takes about two minutes. Currently I call it right in the match arm for `Event::AgentCustomToolUse`. It works, but it feels wrong. What would you do?*

Take it out of the match arm. The loop around `stream.try_next()` reads no events while that arm is busy, so hand the tool to a separate task and let the loop continue.

The choice depends on how the tool is written. Async work goes into `tokio::spawn`. Blocking code goes into `spawn_blocking`. Slow approvals, where a call with the `Ask` permission waits for your allow or deny decision, get the same treatment. Once calls run alongside the loop, follow the client rules for async tools in Managed Agents, which is in beta under `client.beta()`.